Kenji builds a status page for his university lab. One card shows what each Claude Tag Bundle contains, and his first draft sorts the entries alphabetically and shows a red failure banner whenever the list has nothing in it.

Both choices need another look. The Claude API's beta Get Bundle Plugins endpoint (`GET /v1/organizations/claude_tag/bundles/{bundle_id}/plugins`) returns a `BetaClaudeTagBundlePlugins` object, and its `plugin_ids` array lists the Plugins' identifiers in the order the Bundle holds them. Sorting throws that order away, so Kenji should display the array as received. The array is empty when the Bundle holds no Plugins, so a blank list calls for a "no Plugins" label and not a failure banner:

```json
{
  "bundle_id": "capp_011CZkZjLP1cWxj5EtMmdgbq",
  "plugin_ids": [],
  "type": "bundle_plugins"
}
```